**How do I rein in what our Claude agents can reach?**

*I work in IAM, and honestly I can't tell which MCP servers people have connected or which API keys exist. I'd like to see that and then cut access back. Is there an integration for it?*

Opal Security handles both steps. It uses the Claude Compliance API, which lets security platforms monitor Claude activity, to show security and IAM teams how their organization uses Claude, including MCP server connections and API keys. It then tightens what Claude agents can reach by adjusting entitlements in the connected systems, so over-broad access is reduced before it becomes an incident. The Compliance API is available to Claude Enterprise plans and Claude Platform customers; follow the Opal Security setup guide to connect.